**Uploading the Prior Auth Review skill for an organization**

*Team plan, I'm the Organization Owner. Where does the prior auth skill zip go?*

It goes into your organization's skills and plugins in Claude.ai. Open that area, select the add button at the top, and upload the zip file of the Prior Auth Review sample skill. This route applies to Organization Owners on Claude Team and Enterprise plans.

The upload is the last step. Before it, download the ZIP file for prior-auth-review-skill, review the skill thoroughly, and edit it to fit your organization's workflows. Also open Organization settings, search for "Skills", click the first result, and confirm that the switches for skills and code execution are both on.